Diligence, in the 4D Framework for AI Fluency, means taking responsibility for how you use AI. It is one of four competencies, the others being Delegation, Description and Discernment. The framework places Diligence in the Delegation-Diligence loop together with Delegation, the competency of deciding which work goes to humans and which to AI. That loop guides higher-level decisions about when to use AI.